**Q: Most turns in my Claude Sonnet 5.5 conversation are easy, but a few are hard. Can I dial effort up for those without losing the prompt cache?**

Yes, on supported platforms. Claude Sonnet 5.5 accepts a per-message `output_config`, which sets a new effort level partway through a conversation using a `system` message in `messages`. This approach preserves the prompt cache. Changing the top-level `output_config.effort` between requests, by contrast, can invalidate all or part of it.

Check your thinking mode before you build on this. If requests send `thinking: {"type": "between_tools"}`, the mode that skips up-front thinking, effort is fixed for the conversation: a per-message `output_config.effort` at a different level returns a 400 error. Varying effort turn by turn requires adaptive thinking, the default on Claude Sonnet 5.5.